**Q: Could `/claude-api latency-optimize` run up my Claude API bill while it's benchmarking? How do approvals work?**

Nothing billed runs without your yes. In this latency workflow of the claude-api skill, spending needs its own approval, even when you've already allowed edits by asking for changes.

Naming a budget saves repeated prompts. It covers every run that fits inside the amount and nothing beyond it, so going over requires a new yes.

Handoffs don't inherit a blanket approval. If you agree to move to a sibling workflow, such as `cost-optimize` for reducing spend, that agreement only starts it. The sibling's sign-offs and billed runs still need their own yes from you.